`blockMs`, `reclaimOlderThanMs`, `drain` and `autoStop` are the TypeScript option names for the work poller, the SDK helper that claims queued items for a Claude Managed Agents self-hosted environment. Python spells them `block_ms`, `reclaim_older_than_ms`, `drain` and `auto_stop`. For a drain triggered by a webhook, the values below make the poller non-blocking and end it as soon as the queue is empty.

```
Python:     block_ms=None, reclaim_older_than_ms=2000, drain=True, auto_stop=False
TypeScript: blockMs: null, reclaimOlderThanMs: 2000, drain: true, autoStop: false
```

Auto-stop is off because the item handler force-stops each item itself.